Dev, a paralegal in his first month on a privacy team, asks his supervisor what a serious mismatch between a policy and actual practice looks like. Definitions haven't helped; he wants a case.

She shows him the hypothetical in the policy-monitor skill of the privacy-legal plugin, from the GitHub repository anthropics/claude-for-legal. A policy says "we collect name, email, and payment information." A PIA (Privacy Impact Assessment) approved collecting location data. The policy says nothing about location. The skill classifies this as a REQUIRED update, because the company is collecting data it hasn't disclosed.

REQUIRED is the skill's label for a contradicted commitment or for processing that occurs with no policy coverage at all, where not updating creates a material misrepresentation. When the skill's sweep finds such a gap, it quotes the policy, describes what's missing, and drafts language for a human to approve.